**I keep a planning doc in Drive that changes often. If I put it in a Claude project, does it go stale the way chat attachments do?**

The two behave differently. A Google Drive file added to a project's knowledge refreshes from Drive periodically when you open the project, and Claude can use it in every chat in that project. A Drive file added to a single chat remains the copy made when you picked it, without later edits.

For a document that keeps changing, the project is the better fit, with two caveats. The refresh is periodic, so a very recent edit may not be reflected yet. And you can add Drive files only to a private project.